A vault in Claude Managed Agents (beta) is the collection of credentials tied to one end user. In Python it is created with a `display_name` and an optional `metadata` object for mapping it to the developer's own user records:

```python
vault = client.beta.vaults.create(
    display_name="Alice",
    metadata={"external_user_id": "usr_abc123"},
)
print(vault.id)  # "vlt_01ABC..."
```

The call returns the complete vault record, whose fields are `type` (always shown as `"vault"`), `id`, `display_name`, `metadata`, `created_at`, `updated_at` and `archived_at`.